The launch-review skill in Anthropic's product-legal plugin, found in the claude-for-legal GitHub repository, ends its workflow with two possible hand-offs to other skills. When the launch under review comes with substantial marketing, the work passes to marketing-claims-review. When one of the review's findings needs depth, it passes to feature-risk-assessment. Each hand-off is conditional, so it applies only if its trigger is present.